A print shop owner opens her weekly report and sees that revenue shifted. What she actually wants to know is whether she should worry.

The report-pack skill in Anthropic's Small Business plugin addresses that in Step 2. After the report pack has run, Claude is instructed to invoke the `business-pulse` skill for the same period the pack covered. The period goes in, and five things come out: cash, sales trend, pipeline, a watch list, and the one thing needing attention.

The skill treats this snapshot, called the pulse, as context and not as a second report. It exists to answer the question the pack always raises: "the numbers moved, but is the business fine?" The pulse figures belong to `business-pulse`, and report-pack does not recompute them, so the shop owner sees one set of figures.